A high-school robotics coach has nearly finished a Python demo. A student asks "Whats the current time?", Claude requests the clock function, the code runs it, and the output is stored in the conversation. What she lacks is the last step that turns the raw value into a spoken-style answer.

In the Claude API that step is one more call to `client.messages.create`:

```python
client.messages.create(
    model=model,
    max_tokens=1000,
    messages=messages,
    tools=[get_current_datetime_schema]
)
```

Here `messages` is the full history: the student's question, the assistant message with the tool use block, and the user message with the tool result block. The `tools` list repeats the function's schema, which Claude needs in order to understand the tool references in that history. Claude answers with a final message that works the time into a natural response.